Chloe hands Claude a long task in VS Code and switches to her browser. Twenty minutes later she finds that it had been waiting for her answer almost the whole time. Her fix so far was a kitchen timer.

The Claude Code VS Code extension has a better tool. Version 2.1.354 (December 21, 2026) added optional system notifications to the extension's new look, for when Claude needs the user while they are in another window. Chloe enables them by turning on the `claudeCode.systemNotifications` setting.

A second addition in that release covers a leftover in her shell profile. The extension gained a warning for when `DISABLE_PROMPT_CACHING`, or a per-model variable such as `DISABLE_PROMPT_CACHING_OPUS`, turns prompt caching off. The warning can be dismissed if caching is off on purpose; Chloe's was an accident, so she removes the variable.